Among the skills in the Vaadin plugin, which the Claude marketplace lists for building Vaadin applications, is one for code review. This skill has a specific target: it reviews code for workarounds in places where Vaadin already has an API. The listing names it together with the plugin's other skills, such as project setup and form layouts.